**Q: We've settled on a total marketing budget. Am I right that Anthropic's campaign planning skill would have us put all of it into short-term, results-driven spend?**

That isn't its advice. The campaign-plan skill in Anthropic's marketing plugin says: "Within the marketing budget, allocate across brand (long-term) and performance (short-term)". Both kinds of marketing get a share, with brand treated as the long-term investment and performance as the short-term one. The guidance appears under the skill's percentage-of-revenue method, an approach that first sizes the overall marketing budget as a share of revenue, using an industry benchmark of 5-15%. The division between brand and performance then happens inside that total.